**Sending Claude a picture that is already hosted online**

An image on the web does not have to be embedded as base64 in the request body, because the Claude API can take a reference to its address. The accepted file types are WebP, GIF, PNG, and JPEG (`image/webp`, `image/gif`, `image/png`, `image/jpeg`). This option is missing on Claude Models on Google Cloud (Google managed) and Amazon Bedrock, where base64 is the only choice, and it fails if an organization admin has disabled images by URL. The mechanism is the `url` source type in the `image` content block.